**Anatomy of an approved callback URL**

The success callback in Sign in with Claude (beta) is the redirect that `auth.claude.com` sends to your redirect URI after the user approves your app:

```text
https://app.example.com/claude/callback?code=AUTH_CODE&iss=https%3A%2F%2Fidentity.anthropic.com%2Fusers&state=RANDOM_STATE
```

Here `state` is the random value your back end created for the sign-in, and `iss` is the URL-encoded issuer. The `code` can be used a single time and expires after 5 minutes. Once the callback checks pass, send it to the token endpoint right away.